**Q: Before I tidy up environments and block a few MCP hosts on self-hosted Claude Managed Agents, can any of that affect our schedules? And who brings one back?**

Yes, both changes can. The server pauses a scheduled deployment when something that it uses, such as an environment or a vault, is archived or missing. Blocking the host of an MCP server that it uses pauses it in the same way.

Recovery falls to the person who created the scheduled deployment. That creator fixes the error and then unpauses it. The scheduled deployment's runs are where to look for the error.

Archiving an agent has a different outcome: the server archives the scheduled deployment, and you create another one with an active agent.